The `compact_20260112` edit, which enables Claude's threshold compaction beta (automatic summarization at a token trigger), has one valid form on a message thread, the append-only conversation that the API stores. `pause_after_compaction` must be `true` and `instructions` must be absent, while `trigger` may be set. Anything else returns a 400 error. The form works on the Claude API, Claude Platform on AWS, and Claude in Microsoft Foundry.

```json
{ "type": "compact_20260112", "pause_after_compaction": true }
```